Layerz: Financial Models is a Claude marketplace plugin whose agent-built financial models, according to its listing, are versioned. The same listing says the models are exported to standard Excel with live formulas. These models cover budgets, forecasts, business plans and cash flow plans, which an agent builds and keeps using the plugin.